# Worked Example: Scoping a Stablecoin Rollup in TRES Finance

Suppose a user of the TRES Finance plugin for Claude Code writes: "We have too many transactions. Suggest rollup rules for Q1 2025, just stablecoins." A rollup rule merges repetitive sub-transactions into one entry per interval, and this message is the kind that the `tres-rollup-rules` skill is meant to trigger on. Both "too many transactions" and "suggest rollup rules" are among its trigger phrases. Had the user not asked, the skill would still direct Claude to suggest rules on seeing a wallet with high-frequency activity or noisy ledger entries.

**Period.** "Q1 2025" is read as an analysis window, from `2025-01-01T00:00:00Z` to `2025-03-31T23:59:59Z`. It restricts only the discovery queries and is not the date range of any rule. Without a period, all history would be analyzed.

**Wallets.** None were named, so the default of all wallets applies.

**Assets.** The default is all non-spam asset classes, which this user narrowed to stablecoins. A class such as USDC can span many asset keys and chains, while each rule targets one key, so any USDC proposal has to name a single key.

**Hints.** The user gave no clustering guidance. It is optional, and could have been something like "group ETH transfers by methodId".

The skill has Claude confirm this scope briefly and begin. The inventory step lists wallets:

```graphql
query Wallets { internalAccount { totalCount results { id name identifier parentPlatform platforms balancesCount status } } }
```

Each integer `id` returned serves as a rule's `internalAccountId`. Platform information comes from the `platforms` list and the `parentPlatform` string, since wallets lack a singular `platform` field.